**Is there a special command to make Claude use a connector? Mine is connected and the toggle is on, but I don't know what to type.**

Just send a message that needs the service. With the connector's toggle on in the chat (select **+** in the message box and look under **Connectors** or **Plugins**), ask Claude for something that the connected app holds.

For a calendar connector, you could write "What's on my calendar tomorrow afternoon?" For an issue tracker, try "Summarize the open issues assigned to me". Claude can ask for your approval before it uses one of the connector's tools, in which case you select **Allow once** or **Always allow** to let it proceed.